**Your own marketplace for a Claude Code plugin**

Your own marketplace is a git repository or other host containing a `.claude-plugin/marketplace.json` file that lists your Claude Code plugin. Anyone who can reach the repository can install from it, and the repository can be a private one that your team can clone. Users install the plugin by name and update it with a command. Automatic updates are off on this route. This file lists a plugin kept at the repository root:

```json
{
  "name": "your-marketplace",
  "owner": { "name": "Your Name" },
  "plugins": [
    { "name": "deploy-helper", "source": "./" }
  ]
}
```